**Q: Our OpenTelemetry collector shows `deferred` on a Claude for Excel script that only read some cells. I assumed `deferred` meant an edit was waiting. Is this a bug?**

No. In Claude for M365 spans, `tool.accept_decision` `deferred` says nothing about whether anything changed. It marks six tools that the add-in doesn't hold for approval before they start: `execute_office_js`, `store_blob`, `present_draft_email`, `present_draft_event`, `set_appointment_recurrence` and `update_writing_style`.

The recorded value follows the permission mode. In "Ask before edits" and "Accept all edits" mode, those six are usually recorded as `deferred`, whether or not they write, so a read-only script gets it too. In "Skip all permissions" mode they are usually recorded as `auto_accept`. This applies to custom collectors for Claude Enterprise and for direct-provider deployments (Bedrock, Vertex AI, Foundry, or an LLM gateway).